A chief information officer's company has already committed to spending a set amount with Anthropic, and now the security group wants an exposure management tool that runs on Claude. He wonders whether the existing commitment can help pay for it. For Tenable Hexa AI it may. The product is available through Claude Marketplace, and eligible customers can put a portion of their Anthropic commitment toward the purchase. Two limits matter here: the option applies only if the company is eligible, and it covers a portion of the commitment. To find the right path for his organization, the Claude Marketplace listing directs him to contact the team. Tenable Hexa AI is the agentic AI engine of the Tenable One Exposure Management Platform.